Five separate questions about the same quarterly report do not need five copies of the report sent to Claude. Each Messages API request can carry a short reference instead, a content block holding the report's `file_id`, obtained from one earlier upload. The report's content still counts as input tokens when messages use it. The feature that provides this upload-once, reference-by-ID workflow is the Claude Files API, which Amazon Bedrock and Google Vertex AI don't offer.